**Code review: parsing `purview_sensitivity_labels` in Python**

The Compliance API for Claude Enterprise can report a file's Microsoft Purview sensitivity labels (beta) in an object named `purview_sensitivity_labels`, which holds a `type` string and a `labels` array. This Python function was submitted to summarize the parsed JSON for one file:

```python
def summarize(file):
    info = file["purview_sensitivity_labels"]
    if not info["labels"]:
        return "unlabeled"
    return [(l["label_id"], l["set_at"]) for l in info["labels"]]
```

**The field may not exist.** It can be absent or `null`, which means Anthropic recorded no answer, for instance because the upload predates labels. The file can still have a label.

**An empty list does not prove the file is unlabeled.** With `type` set to `found`, `labels` holds at most 16 entries and can be empty or incomplete.

**`type` is ignored.** `unreadable` (a damaged or password-protected file, for example), `not_applicable` (an image, for example), and `not_checked` (a file over 30 MiB or an unfinished read) mean different things. An unrecognized value should fall back to `not_checked`.

**Only `label_id` is guaranteed.** It is the label's GUID. Fields such as `set_at`, `entra_tenant_id`, and `has_protection` can be `null` or missing.

The revised version:

```python
def summarize(file):
    info = file.get("purview_sensitivity_labels")
    if info is None:
        return "no_answer", []
    kind = info["type"]
    if kind == "found":
        return kind, [(l["label_id"], l.get("set_at")) for l in info["labels"]]
    if kind in ("unreadable", "not_applicable"):
        return kind, []
    return "not_checked", []
```

One caution applies to downstream use. Anyone able to edit a file can alter or strip these values before uploading it, so they describe what the file stated at upload.